To tell Anthropic's Terraform provider which agent, and which version of it, a Claude Managed Agents agent may spawn as a session thread, two values can be given. One is the agent ID, a String. The other is the version, a Number that cannot be lower than 1 when it is set. They go in the optional `id` and `version` fields of an `agent` entry in `multiagent.multiagent_20261001.subagents.enabled.predefined_agents` on the `anthropic_beta_agent` resource. In this fragment, `reviewer` is a second resource of that type.

```terraform
subagents = {
  enabled = {
    predefined_agents = [
      { agent = { id = anthropic_beta_agent.reviewer.id, version = 2 } },
    ]
  }
}
```